**How to let members skip approvals for connector write tools in Claude Cowork (Enterprise plans)**

Suppose members with the "Custom" role should be able to use a write-capable tool on your Jira connector in Claude Cowork without approving it for each task. Three settings have to agree.

1. **Set the organization-wide tool policy.** Under Organization settings > Connectors, set the tool to "Always allow."
2. **Set the role grant.** On the Connectors tab of the role editor, give at least one of the member's custom roles "Always allow" for the tool. The member's effective ceiling is the stricter of the policy and their highest role grant, so it reaches "Always allow" only when both do. At that ceiling the personal menu offers Always allow, Needs approval, Blocked, and Always ask where that option is available.
3. **Turn on the Cowork setting.** Cowork has its own organization setting named Allow "Always allow" for connector tools. It starts out off, and no custom role grant overrides it. With steps 1 and 2 done and every role at "Always allow," members still approve write-capable tools per task until someone enables it.

You can recognize a missed step 3 easily: the write tools work, but "Allow for all tasks" is grayed out and each task needs approval.

**Where the procedure applies.** Anthropic's servers enforce connector permissions, and Cowork in the cloud and on desktop gets the same full enforcement as Claude on web and desktop. Blocked connectors stay hidden, blocked tools are grayed out, and the approval menu stops at the ceiling.

**Where it doesn't.** The permissions cover only connectors added under Organization settings > Connectors. A connector that a member runs locally on their own machine is outside them. So is Cowork deployed on a third-party platform, which you manage with MDM instead.